**Quick code-reading question: what does the entry point of the Python orchestration mode example for the Claude API do first?**

It chooses a task, builds the agent and prints the result of one turn:

```python
task = (
    sys.argv[1]
    if len(sys.argv) > 1
    else "Explore the current directory, then give a thorough review: what it does, "
    "code-quality issues, and concrete improvements."
)
agent = ModeAgent(MODEL)
print(agent.turn(task))
```

The first command-line argument becomes the task when one is present, and the built-in review prompt is the fallback. `ModeAgent` is the example's agent loop, and its `mode_on` parameter defaults to `True`, so this first turn runs with orchestration mode active. Note that the bash commands in that turn run unsandboxed on your machine.